**A workspace was added and the sync script missed it**

Noor, an organization administrator, mirrors her Claude API trace export settings into a spreadsheet. Her script refreshes a row only when the modification time is newer. A colleague added one workspace to the export yesterday, and the spreadsheet never picked it up.

The gap comes from how `updated_at` works on a telemetry destination, the beta Claude API object for a registered OpenTelemetry endpoint. A destination of type `include` or `exclude` has a workspace list, and the two ways of changing that list behave differently:

- Adding or removing a single workspace on the list doesn't change `updated_at`.
- An update to the destination that changes the list does change `updated_at`.

Her colleague took the first route. Noor's script therefore can't treat an unchanged `updated_at` as proof that the workspace list is unchanged, and it should check the list separately.